Yusuf's team has a curated catalog of Model Context Protocol (MCP) servers, served through an API they designed themselves. Each application that wants to read it needs a custom adapter, and he is tired of explaining the format.

Turning the catalog into a subregistry solves this. An aggregator is a downstream consumer of the MCP Registry that adds value, and a subregistry is an aggregator that also implements the OpenAPI spec defined by the MCP Registry. The spec is published at `https://github.com/modelcontextprotocol/registry/blob/main/docs/reference/api/openapi.yaml`.

Once Yusuf's service implements that spec, clients such as MCP host applications can consume its server metadata through a standardized interface instead of his home-made one. The MCP Registry is in preview, so he should expect that breaking changes may occur before general availability.